# Keep the old behavior or accept the new? Five choices when leaving 0.14.0

Upgrading self-hosted Claude Managed Agents from 0.14.0 or earlier to 0.20.0 changes several defaults. For each one, decide whether your agents and clients depend on the earlier behavior.

**1. Do agents on Kubernetes leave processes running?** After 0.15.0, an idle sandbox ends after about 5 minutes and takes its processes with it. To keep the old default, set `sandbox.idleTimeout` to `30m` in every sandbox values file. This choice also applies to upgrades from 0.15.0.

**2. Should sandboxes on Kubernetes keep the same egress?** You must pick something, because `helm upgrade` requires `egress.mode` in every sandbox values file. The old default corresponds to `publicInternet`, used with `egress.clusterCIDRs` and `egress.cmaServer`.

**3. Do agents use `web_search` or `web_fetch`?** Web tools are now off by default, so turn them on if you need them. Otherwise, an agent that names either tool and leaves it on can't start sessions, and other agents lose the tools without any error.

**4. Must an individually paused session stay stopped?** Sessions paused one at a time in 0.14.0 can run again. Pausing the session's agent before the upgrade keeps it stopped, but that also stops every other session of the agent. Weigh the one session against the rest.

**5. Do clients on other machines connect to a Docker Compose stack?** Port 8400 listens only on `127.0.0.1`. To serve remote clients, put a TLS proxy on the Docker host.